The value `"updates"` for `thinking.display` treats two kinds of thinking block differently in the Claude Messages API. Blocks that hold progress updates, the short notes between tool calls, get their text. Blocks that hold reasoning stay empty. On supported models such as `claude-sonnet-5-6`, the rendering rule is therefore simple: any thinking block with text can go on screen as a status line, and the reasoning remains hidden. The setting is in beta and requires `thinking-display-updates-2026-08-18` on each request.